A security lead has switched off, by company policy, the Claude Code mode that bypasses permissions, and she asks whether developers in VS Code can still select it from the menu. As of Claude Code 2.1.69, the VS Code permission mode picker respects `permissions.disableBypassPermissionsMode`. It reads the value from the effective Claude Code settings, and those include managed/policy settings like the ones she controls. When the setting's value is `disable`, bypass permissions mode is hidden from the picker. So with `permissions.disableBypassPermissionsMode` set to `disable` in her managed settings, developers on 2.1.69 don't see that mode among the choices in VS Code.